**Running the Agent Proxy as a Linux service**

To keep Claude Code's self-hosted Agent Proxy (public beta) running on a Linux VM under its own non-root account, have systemd launch that account's `claude` by full path. If the account's home folder is `/var/lib/agent-proxy`, the relevant lines read:

```ini
User=agent-proxy
Group=agent-proxy
ExecStart=/var/lib/agent-proxy/.local/bin/claude self-hosted-agent-proxy run
```

Confirm first that the program, its settings and its request hooks can be modified by nothing except root and the proxy's account. The unit that holds these lines is saved as `/etc/systemd/system/agent-proxy.service`.